**Order of checks for `was found without a corresponding ... block`**

The Claude API error containing `was found without a corresponding ... block` means that the follow-up request keeps a waiting server tool from running. A server tool is waiting when its `server_tool_use` or `mcp_tool_use` block has no result block. Use the error message and the previous `stop_reason`, and take the first case that matches:

1. The message shows that the request no longer defines the tool.
2. The previous `stop_reason` was `tool_use`.
3. The previous `stop_reason` was `pause_turn`.